Skills need somewhere to execute, and in the Messages API that place is the container of the code execution tool. For this reason a request that uses Agent Skills (modular instructions, scripts and templates for Claude) has two requirements. One is adding the code execution tool. The other is declaring each Skill by giving its `type` together with its `skill_id`, and those declarations go in `container.skills`.